Whenever Kenji, a home baker, looks up why dough rises faster in a warm kitchen, the explanation spends most of its length on basics he learned years ago. He worries that a picture from Claude would do the same.

One line in the prompt addresses this. When Claude builds an inline visual (a diagram, chart or interactive piece within its chat answer), mentioning what you already understand tells Claude what to skip, so more of the visual ends up on the unclear part. A student who said they knew a planet speeds up near the sun, but not why, got the "why" animated.

Kenji can follow that pattern: "I already know yeast produces gas and that warmth speeds it up. What I don't get is why temperature matters so much. Show me with an interactive visual."